**Q: I've only ever sent Claude text. Can it look at pictures too, and what would I use that for?**

Yes. Claude has vision capabilities, which means you can include images in your messages alongside your text. Once an image is in the message, you can ask Claude to analyze it, compare it with other images, count the objects in it, or carry out other visual tasks.

The applications range from document analysis to automated assessments. An insurance company, for instance, can have Claude evaluate fire risk from satellite photos of a property. If you use Claude through Amazon Bedrock, each image goes into the user message as its own image part. Write the accompanying prompt as carefully as you would for a text task, since guidelines, analysis steps and examples can dramatically improve visual accuracy.